**Cached tokens still eat into my Claude API rate limit like any other input, correct?**

Not when they are cache hits. On the Claude API, prompt cache hits are not deducted against your rate limit. That makes better rate limit utilization one of the reasons to choose the 1-hour cache duration.

Suppose a large document prefix is reused every 20 minutes. With the default 5-minute lifetime, the entry has expired by the next request, so that request misses. With a 1-hour lifetime, the request can hit the cache instead:

```json
"cache_control": {"type": "ephemeral", "ttl": "1h"}
```

The 1-hour duration carries an additional cost. If you already send the prompt more often than every 5 minutes, stay on the 5-minute cache, which refreshes at no extra charge.